**The window for removing an External Storage**

Until the first workspace uses a customer-owned Google Cloud bucket, Anthropic's record of it, the External Storage, can still be removed. During that period its status is `pending_configuration` or `available`, and Anthropic removes the record at once without touching your bucket or its own grants in your project. Once a workspace has used the bucket, the option is gone. In the Claude Admin API for Enterprise Frontier Safeguards (beta), the Python SDK call is `delete`:

```python
client = anthropic.Anthropic()

deleted = client.beta.organization.external_storage.delete(
    "estrg_01SDCCSbTxrXDpWc1phhtcfK"
)

print(f"id: {deleted.id}")
```